`any` and `tool` are the `tool_choice` values that share the higher count for the Claude API's tool use system prompt, which the API includes automatically when a request provides at least one tool. On Claude Opus models, that count is 406 tokens for Claude Opus 5, 410 for Claude Opus 4.8, 804 for Claude Opus 4.7, 589 for Claude Opus 4.6 and 588 for Claude Opus 4.5. Claude Opus 5.6 and Claude Opus 5.5 have no count listed for these two values.